Four partners at a small architecture studio each chat with Claude on their own accounts, and every month the office manager collects four receipts and reimburses them one by one. She wants a single arrangement made for a group that works together.

The Claude Team plan fits. It is a paid plan for the Claude chat experience, built for teams, and it lets an organization manage access and billing in one central place. Each member gets a larger per-session usage allowance than the Pro plan provides.

One condition comes first: the Team plan is currently available only in certain supported locations, so she should confirm that the studio's location is supported before planning the move. Visiting claude.ai/upgrade shows the current pricing for her location.